Olamide inherited a research assistant project whose Python environment was pinned a while ago. She wants to add a panel of past conversations, but before she writes the line below she has to know whether her installed Claude Agent SDK package is recent enough.

```python
from claude_agent_sdk import list_sessions
```

`list_sessions()` is one of the SDK's session management functions, the set that reads stored conversation transcripts back from disk and organizes them. These functions landed in `claude-agent-sdk` v0.1.51, so her project needs that version or a later one. She upgrades with:

```bash
pip install -U "claude-agent-sdk>=0.1.51"
```

She then raises the pin in her project's dependencies to match, so that teammates who install it also get a version with listing, reading, renaming, tagging and forking of sessions.